A lecturer preparing a seminar for new graduate students wants two contrasting cases showing that a discovery can matter for different reasons. The Optimization Function Selection skill in Anthropic's bio-research plugin supplies a pair under its Basic Science framework, which scores projects on how much was learned and how general the object of study is.

The first case is the ribosome stalling complex, rated high on generality and medium on learning. It updates understanding of translation, a fundamental process, and scores well because translation is universal.

The second is the Oxytricha germ-line nucleus, rated medium on generality and high on learning. Its genomic acrobatics may not be common to other organisms, but the elegant mapping scores highly on how much was learned. As a bonus, the skill notes, it may yield tools for genome editing. Each case earns its impact mainly on one axis.